# Architecture decision record: where the support agent's tools run

**Status:** accepted. **Product:** Claude Managed Agents (beta), Python SDK.

**Context.** The agent reads a ticket, looks up an order, reads the help center with `web_fetch`, and drafts a reply. None of its tools has to run on infrastructure that we control.

**Options considered.**

| | Cloud environment | Self-hosted sandbox |
| --- | --- | --- |
| Who secures the sandbox | Anthropic | We do, including isolation and hardening |
| How sandbox traffic is limited | `limited` networking on the environment | Equivalent rules in our own firewall |
| Environment variable credentials | Available | Not available |
| Compliance coverage and session history retention | Unaffected by the choice | Unaffected by the choice |

**Decision.** We use a cloud environment, the recommended option unless tools must run on our own infrastructure. The last row played no part, since it is identical for both.

**Configuration.**

```python
environment = client.beta.environments.create(
    name="support-agent",
    config={
        "type": "cloud",
        "networking": {
            "type": "limited",
            "allowed_hosts": ["help.example.com"],
        },
    },
)
```

**Consequences.**

- Each create request must state `networking` explicitly, because a request that leaves it out might end up `unrestricted`.
- `allowed_hosts` holds one entry, the help center. The order lookup is executed by our application, so it requires no host.
- Files, memory stores, and GitHub repositories that we attach later remain available to the agent whatever `allowed_hosts` contains, so attaching one is no reason to extend the list.
- On Amazon Bedrock, some Managed Agents security settings are unavailable or have other defaults, so a move there reopens this record.